`listZoomRooms`, `addZoomRoom` and `listUnassignedZoomRooms` are three Zoom Phone API operations that need no room ID in their paths. The first lists Zoom Rooms under a Zoom Phone license. The second adds a Zoom Room to Zoom Phone, using POST on the same path as the first. The third lists Zoom Rooms without a Zoom Phone assignment. They are recorded in the Phone reference of the Zoom plugin (anthropics/knowledge-work-plugins).

```
GET  /phone/rooms              listZoomRooms
POST /phone/rooms              addZoomRoom
GET  /phone/rooms/unassigned   listUnassignedZoomRooms
```